**Q: When the ramp onboarding goes over the commands, does it just list what each one outputs?**

It goes further than that. The ramp skill in Anthropic's legal-clinic plugin (anthropics/claude-for-legal) walks new students through six commands: `/client-intake`, `/draft`, `/memo`, `/research-start`, `/status` and `/client-letter`. For every one of them, Claude is told to explain three things: what the command does, what it explicitly doesn't do, and what the student verifies before relying on it. Take `/research-start` as an example. It produces a roadmap of statutes to check, case law areas and search terms, and those items are leads, not authoritative cites. This command review is Part 2 of the walkthrough and is allotted 5 minutes.